**Server setting or sandbox setting? Picking the right file**

Decide first which half of the stack you want to change in a Kubernetes deployment of self-hosted Claude Managed Agents. The two Helm charts keep separate values, each explained by comments in the chart's own file. For the dispatcher and sandbox pods, read the shorter path, `kubernetes/chart/values.yaml`. For the servers, open the path that includes `server`: `kubernetes/server/chart/values.yaml`.